**Can a developer still turn off Claude Code telemetry after the endpoint is locked?**

Pinning the OpenTelemetry endpoint in Claude Code's managed settings doesn't stop a developer from switching a signal off or sending it to the console exporter instead. The startup cleanup in v2.1.217 or later removes conflicting endpoint, protocol and credential variables, yet it leaves the developer's exporter choice in place. An administrator who wants to close that gap sets the selectors in managed settings too: `OTEL_METRICS_EXPORTER`, `OTEL_LOGS_EXPORTER` and the beta `OTEL_TRACES_EXPORTER`. Organizations using several admin sources should confirm how their `env` blocks merge. This guidance isn't meant for sessions whose collector comes from the Enterprise Admin Console.